Step 0.5 of `/claude-api hillclimb` lists the checks that an eval for a Claude-powered app must pass before round 1 of iteration. The list is a subset of the full eval audit checklist, not the whole of it. Each check on it guards against a failure that has silently wrecked a run. Clearing Step 0.5 does not excuse the eval from the full audit of its cases, runner and grader.